**Q: What object do I get back in Python when Claude calls a tool, and where are the arguments?**

The Anthropic Python SDK returns a `ToolUseBlock` in the response's `content` list. This one came from Claude Haiku 5.5 calling a mock `web_search` tool:

```
ToolUseBlock(id='toolu_01SpdeYBZfEhEMHUgC45MLau', caller=DirectCaller(type='direct'), input={'topic': 'Miami Grand Prix 2026 race winner'}, name='web_search', type='tool_use')
```

The arguments are in `input`, here a `topic` value. The `name` field says which tool Claude wants, `id` is an identifier prefixed with `toolu_`, `caller` holds a value such as `DirectCaller(type='direct')`, and `type` is `'tool_use'`. Locate the block by that type rather than by position, since Claude Haiku 5.5 may return thinking blocks before it.